Adding "please act more freely" to the prompt did little for a property manager's maintenance-ticket agent. Running on Claude Fable 5.2, it still gives up after one failed lookup and halts the queue whenever a single ticket errors.

That phrase is too vague. Three concrete edits to the agent's context target the built-up caution:

1. **Prune memory.** An old note such as "never retry" keeps being followed by Claude Fable 5.2, so delete it once it is no longer relevant.
2. **List the routine steps.** Name what the agent may do with no approval, for example tagging a ticket or looking up a vendor.
3. **Revisit stopping conditions.** A rule like "stop and review at the first error" can block autonomous work. Remove or narrow the ones that aren't needed.

For risky or irreversible actions, the developer retains a confirmation step of their own.